Onboarding notes at a boat-rental platform tell new IT staff to "check our Claude setup against Anthropic's advice in the Security Center". A new engineer scanned the sidebar for that name and found nothing.

Two names refer to the same place. In claude.ai, the engineer opens **Organization settings** and picks the sidebar item labeled **Security posture**; the page that loads is headed **Security Center**. It compares the organization's Claude settings with Anthropic's recommended security controls, such as single sign-on, and gives each control a result. It reports on the settings and leaves them unchanged.

The fix for the notes is to give both labels in order:

1. claude.ai Organization settings
2. Security posture (sidebar item)
3. Security Center (page heading)

Security tools can read the page's recorded changes and current results through the Compliance API once it is enabled.